`bin/aomhost` is a directory in the Zoom Windows Meeting SDK whose treatment at deployment depends on the build's architecture. According to the Zoom plugin's deployment guide, x64 and ARM64 builds remove the directory. An x86 (32-bit) build keeps it, and the Microsoft Visual C++ (VC++) runtime DLLs are then copied into two places: `bin` and `bin/aomhost`.